A connection that looks stalled for half a minute may be behaving normally on the Claude API. When a response is held to a JSON schema, it streams in larger pieces, and pings can be spaced 30 seconds apart during a long pause. A 15-second idle timeout would cut such a stream off early. Clients need idle timeouts long enough to cover these gaps whenever they stream structured outputs.